**Is there a switch that stops agents from launching dynamic workflows? Ops lead here, and we're still in a trial period on a newer self-hosted Claude Managed Agents release.**

Yes. Set `workflows.enabled` to `false`, and do it now, before any agent has started a run.

The timing matters if the release you might go back to is 0.18.0 or earlier. Those releases refuse the database as soon as an agent has started a dynamic workflow run, and a run that failed still triggers the refusal. From that point you can't redeploy the old release and keep your records. You would have to restore the backup and lose what was written since it started. The setting prevents a first run, so it helps only while no run has begun.